**Q: I'm adding an example script to anthropic-sdk-ruby. What goes at the top, and which Sorbet strictness level do I pick?**

Examples are executable scripts, linted and type-checked with everything else. A client example starts with these elements:

```ruby
#!/usr/bin/env ruby
# frozen_string_literal: true
# typed: strong

require_relative "../lib/anthropic"
```

The `# typed:` comment is the sigil that sets Sorbet's strictness. The repository's CLAUDE.md says to match neighbouring examples of the same kind. Client and streaming examples are `typed: strong`, and tool runner examples are `typed: true`. The other `BaseModel`/`BaseTool` DSL examples (tools, structured output, input schemas) can't type-check today and stay `typed: false` or unsigilled, where Sorbet checks little beyond syntax and constant names.